Persistent MCP tool approvals can be limited to scheduled tasks in Claude Desktop on 3P, the third-party deployment, by combining two managed-configuration keys. The administrator turns off `mcpPersistentAlwaysAllowEnabled`, which withdraws the persistent "Always allow" options, and then restores the option for scheduled tasks alone by giving a limit of at least 1 day to `mcpScheduledTaskApprovalLifetimeDays`. A value of `0` does not restore it.